A developer who wants traces of Claude API calls from an app on Anthropic's Google Cloud platform has one thing to look up first: whether the API tracing documentation page mentions Claude Models on Google Cloud (Anthropic managed) by name. That mention is the deciding condition. A reference to Vertex AI doesn't count, since Vertex AI is a different platform run by Google. The feature gated this way is OpenTelemetry tracing of API spans (destinations).